A payments analyst wants an agent that searches her team's database for suspicious cases, waits for a person on risky ones, and records what was decided.

`CMA_with_mongodb_atlas.ipynb`, a Claude Managed Agents notebook in anthropics/claude-cookbooks, builds this on MongoDB Atlas. It shows three connection paths: a host-side custom tool, a self-hosted sandbox, and self-hosted MCP. It also presents four retrieval patterns: vector, full-text, RRF hybrid and `$graphLookup`.

The end-to-end example is a human-in-the-loop fraud-review agent. It records decisions and an append-only audit trail in the same cluster, and it pauses on risky cases via the `requires_action` gate. The notebook shows an auto-resolving gate for CI and the webhook handoff for production.

To run it, she needs `MONGO_URI` set to an Atlas SRV connection string; an M0 free cluster works.